**`Session failed: program not found:`**

`Session failed: program not found:`, or `Session failed: spawn error:` with `ENOENT`, can appear in the terminal of a `claude remote-control` server, which serves local Claude Code sessions for Remote Control. The server's program file is gone and Claude Code found no newer version to run, so new sessions fail. Stop the server, install Claude Code again if `claude` doesn't run in your shell, and run `claude remote-control` once more. Before v2.1.318, new sessions failed like this even when a newer version was installed.